Calling Claude on the `bedrock-runtime` endpoint of Amazon Bedrock from Ruby or PHP takes two dependencies, with the Anthropic one limited by a version constraint. A Ruby Gemfile gets the lines `gem "anthropic", "~> 1.0"` and `gem "aws-sdk-bedrockruntime"`. In PHP the constraint is different, keeping the Anthropic SDK under 1.0, and one Composer command brings in both packages: `composer require "anthropic-ai/sdk:<1.0" aws/aws-sdk-php`.